Where IAM, CloudTrail and billing resources are scoped, and where the model actually runs, are answered by different settings on Claude Platform on AWS. Pinning inference to a geography is done by sending `inference_geo` with a request (on Claude 4.6 and later models) or by configuring a workspace default. The scope of those AWS-side resources comes from somewhere else, as does the gateway endpoint that clients must call: both follow the AWS region the workspace is bound to.